**Events and webhooks in Claude Tag**

Events from services connected to Claude Tag go straight to Anthropic. GitHub activity is an example of such an event. Because Anthropic receives these deliveries directly, the organization has no inbound listener to set up on its own side, and the team preparing its network for Claude Tag can leave that item off its list.